**Q: I assume that if the sample size script errors out, the clinical-trial-protocol skill just stops and I lose the rest of Step 4?**

No, the skill is written to continue. In Step 4 of this skill from Anthropic's healthcare plugin, a failed sample size calculation tells Claude to show a warning and fall back to a pattern-based approach, taking the enrollment target from similar trials found in Phase 1. The warning stresses that a biostatistician must review and validate the number:

```
Warning: Sample size calculation could not be performed.
Error: [error message]

Falling back to pattern-based approach using similar trials from Phase 1.
⚠️  IMPORTANT: Sample size requires biostatistician review and validation.

Proceeding with protocol generation using enrollment target from similar trials.
```